Every time a film crew's call-sheet agent is told to check in with the producer, the developer's code pops that instruction off the conversation list one step later so it won't linger.

The Claude API has a built-in way to limit an instruction's life. A system entry in `messages` with `clear_at` is a turn-scoped system message, and its instruction holds until the next user message:

```python
messages.append(
    {
        "role": "system",
        "content": "The user hasn't heard from you in a while: say in a few words what you're doing, then continue.",
        "clear_at": "next_user_message",
    }
)
```

The feature is in beta under `mid-conversation-system-clear-at-2026-08-21`. The cleanup code should go, because these entries are meant to stay where they were appended. With each one left in `messages`, the prompt cache keeps matching and the thinking blocks that come later remain valid.